**Q: I need outputs longer than 128K tokens. Any way to get that from Claude, ideally on Claude Opus 5.6?**

There is a beta route for some models, but Claude Opus 5.6 isn't listed for it. On the Message Batches API, this beta header allows up to 300k output tokens:

```
output-300k-2026-03-24
```

The supported models are Claude Opus 5.5, Claude Opus 5, Claude Sonnet 5.5, Claude Sonnet 5, Claude Haiku 5.5, Claude Opus 4.8, Claude Opus 4.7, Claude Opus 4.6 and Claude Sonnet 4.6. Claude Fable 5.2, Claude Opus 5.6 and Claude Sonnet 5.6 are absent from that list, leaving Claude Haiku 5.5 as the only latest-lineup model on it. The higher limit applies to batches; the synchronous Messages API limit for the four latest models is 128K tokens.